Managed Agents effort on Amazon Bedrock is set with `effort` on the agent's model object or in a session's model override, and it controls how many tokens Claude spends when responding. The supported models are Claude Fable 5.2, Claude Mythos 5.2, Claude Fable 5.1, Claude Mythos 5.1, Claude Fable 5, Claude Opus 5.6, Claude Opus 5.5, Claude Opus 5, Claude Opus 4.8, Claude Opus 4.7, Claude Opus 4.6, Claude Opus 4.5, Claude Sonnet 5.6, Claude Sonnet 5.5, Claude Sonnet 5, Claude Sonnet 4.6 and Claude Haiku 5.5. Left unset, a default level applies, which for some models differs from the Messages API default.